**`"anthropic"`, `"pptx"` and `"latest"`: reading a Skill entry**

`"anthropic"`, `"pptx"` and `"latest"` are the three values in a typical `container.skills` entry, the object that makes an Agent Skill available in a Claude Messages API request:

```python
{"type": "anthropic", "skill_id": "pptx", "version": "latest"}
```

As the value of `type`, `"anthropic"` says that Anthropic manages the Skill. As the value of `skill_id`, `"pptx"` identifies the PowerPoint Skill. As the value of `version`, `"latest"` picks whichever version of that Skill was published most recently. The entry is shown here as a Python dictionary.